**Q: My Windows 10 PC blue-screened when I opened Claude. Now the app launches fine, but the terminal in the Code tab is dead. Are the two related?**

They likely are. Claude Desktop v19.56994.1 (December 22, 2026) improved starting on Windows 10 computers that show a blue screen when Claude opens. After one such blue screen, Claude starts in another way, which makes a repeat less likely, though it doesn't rule one out.

That way of starting has a cost. When Claude is started like this, the Code tab's terminal doesn't work, and neither do `!` commands. A working app with those two features missing after a blue screen matches this behavior.